**Our trial logs for file checks look right. What's the procedure for going live in Inference hooks?**

End the trial the way you began it. If you moved to shadow mode, set **Mode** back to the value you noted. If you stayed in your **Mode** and answered `allow` to file frames, have your AI security server start returning its real verdicts.

Wait about a minute. Then open a chat on claude.ai and upload one file that your rules deny. Verify two things: the upload is refused, and your server's records show the deny.

Choose the test file with care. A plain text or code file might get no file check at all, so it proves little. File checks are a beta part of Inference hooks, available to Claude Enterprise organizations.